**What Terraform can read about an Anthropic RBAC Group**

Six details about an RBAC (role-based access control) Group are available to a Terraform configuration that uses Anthropic's public beta provider. Identity comes from `id` and `name`, the attached roles from `role_ids`, and the way the group was created from `source_type`. The creation time is in `created_at` and the time of the last update is in `updated_at`. All six are read-only, and the data source that exposes them is `anthropic_rbac_group`.